**SDK tool runners versus a minimal event loop (Claude Managed Agents, beta)**

Tool runners in the Python, TypeScript and Go SDKs reconnect to a Managed Agents session for you, which makes them worth considering for production. A minimal hand-written alternative reads the event stream and branches on the `evaluated_permission` of each `agent.custom_tool_use` event. That approach leaves three problems open. It has no recovery from a dropped stream or a restart. It sends no confirmations for built-in or MCP tools. It also executes a custom tool whose call closed during approval, for example because the session was interrupted or a different client denied the call.